**Q: I'm new to the Claude Enterprise Analytics API. In List User Activity, why do one chat's messages seem to land in two different objects?**

`chat_cowork_unified_metrics` holds a `chat` object and a `sessions` object. For chats reached by the rule announced November 20, 2026, a session starts the first time on a UTC day that Claude successfully runs a Bash command, creates a file, or edits a file. Messages before that moment count in `chat`, and messages after it count in `sessions`, so `message_count` can be higher or lower in each object.

In most chats, `connectors_used_count` and `distinct_connectors_used_count` split the same way as messages. Their totals across both objects can also be higher or lower than before.